`maxTurns` is a limit at which a Claude Code subagent stops running. When a subagent, meaning a specialized assistant working in its own context window, stops at this limit, Claude Code marks the output it returns as partial. The work isn't a dead end at that point, since Claude can resume the same subagent so that it continues where it stopped.